The `review-pr-ci` command in the anthropics/claude-cookbooks repository lists the tools it permits in an `allowed-tools` field in its frontmatter, the metadata block at the top of the file. Five entries are Bash patterns covering `gh pr diff`, `gh pr view`, `gh pr review`, `git diff` and `git log`. The other four are the Task, Read, Glob and Grep tools.

```
allowed-tools: Bash(gh pr diff:*), Bash(gh pr view:*), Bash(gh pr review:*), Bash(git diff:*), Bash(git log:*), Task, Read, Glob, Grep
```